An old rack-mounted machine in a radio station's basement produces show transcripts, and a developer assumes it must be containerized before it can authenticate to Claude with a machine identity. The station also has a newer Kubernetes cluster that has never run SPIRE.

The basement machine can stay as it is. Workload Identity Federation (WIF) through SPIRE, the reference implementation of the SPIFFE identity standard, applies anywhere SPIRE Agent runs: Kubernetes pods, virtual machines and bare-metal hosts. With SPIRE Agent on the host and a registration entry for the transcript job, the job fetches a JWT-SVID (its signed identity token) and presents it to Anthropic's token-exchange endpoint for Claude API access.

The cluster has another option. A Kubernetes cluster without SPIRE can use WIF with Kubernetes, which authenticates with the cluster's native projected service-account tokens instead.